**Q: Our company runs Claude Desktop through Google Cloud. I heard we finally get regular chat in the app too. Is that right?**

Yes. On June 22, 2026, Anthropic announced that the full Claude Desktop app was available in beta on AWS, Google Cloud, and Microsoft Foundry. For organizations that use Claude Desktop through one of those three providers, the announcement added chat alongside Claude Cowork and Claude Code, so all three sit in a single desktop app. Google Cloud is one of the named providers, so your setup is covered. The release was labeled a beta and was aimed at IT teams and admins.